**The structured event logged for each Claude Tag question**

For every question Claude Tag handles as Anthropic's Slack data analytics agent, the data team logs a structured event. The event includes which skill files (markdown instruction files) were loaded and at what version, whether the user reacted with 👍 or 👎 or replied with a correction, and any open data quality warnings on the tables touched. The team's August 13, 2026 article adds that data quality warnings also appear in the answer's footer, so a stale-data alert sits next to the number.